**Q: I already have a verifier subagent review Claude's work at the end. That's the same thing as a feedback loop, right?**

No, Claude Academy's AI-native SDLC playbook treats them as two different things.

The feedback loop is Claude checking its own work with tests, a build, or a screenshot diff. It runs through the whole task, as many times as the work requires.

A verifier subagent is one way to package the final check. It runs in a fresh context window once the session believes the work is done. Because it starts fresh, its verdict is not colored by the assumptions that produced the code.

Your subagent covers that last check. The feedback loop is the repeated checking that happens while Claude is still working.